The template library in `triggering-examples.md`, the agent triggering guide of the agent-development skill in the plugin-dev plugin (repository anthropics/claude-plugins-official), includes templates for test generation, documentation and validation agents. Every template has two parts. One is a prose `description:` in the agent's YAML frontmatter that opens with "Use this agent when you need to...", lists "Typical triggers" and closes by pointing to the body. The other is a "When to invoke" section of prose bullets. The validation template's description shows the pattern:

```yaml
description: Use this agent when you need to validate code before commit or merge. Typical triggers include the user signaling readiness to commit, and an explicit validation request. See "When to invoke" in the agent body.
```